**Pull request description: a change made without the workflow**

*Title:* Send smaller batches of records to the extraction agent

*Context.* Our extraction agent runs on Claude Managed Agents (beta) with dynamic workflows, meaning that it writes a workflow and executes it as a run of phases and threads. The last finished run was slow.

*Why the workflow is not attached.* An edit aimed at a past run's speed, cost or quality should follow a reading of that run's workflow. The rule covers this change even though it touches only our client and leaves the agent alone. The session had been archived, however, and that is one of the cases where the workflow can't be obtained. The others include a session without any run, a run still open, an agent that no longer has the workflow, and a printout whose phase names disagree with `workflow_run.created`. The fallback is the run's events and threads.

*What I read.* These cost no paid turn:

- the phases listed in `workflow_run.created`;
- the first input of every thread;
- the `system` of each agent that the workflow defined.

Together they show how the work was divided and what each thread was first told: one phase gave a single thread most of the records.

*Why I did not wait for a newer run.* A second session has a run open. Normally one waits for an open run to end and then asks for its workflow, but not when the run is paused, when its state is unclear, or when it could last for hours. This one could last for hours.

*Status of the evidence.* Treat this change as an inference from events and threads, not from a workflow.